**As I understand it, the variable for the Zoom Phone Smart Embed iframe address is only an override, so I can leave it out. Correct?**

Correct. In the Zoom Phone environment variable reference of the partner-built Zoom plugin for Claude, `ZOOM_PHONE_SMART_EMBED_URL` is marked optional and described as a "Smart Embed iframe URL override". When you do want to set it, take the URL from the Zoom Phone Smart Embed docs, where it is a path on `applications.zoom.us`. Don't mix it up with the similarly named `ZOOM_PHONE_SMART_EMBED_ORIGIN`, which is a recommended key that sets the allowed postMessage origin.